**`PostToolUse` fires after the effects have happened**

`PostToolUse` is the Claude Code hook event that follows a tool call, so the tool has already run when the hook fires. Files it wrote, commands it executed and network requests it sent have taken effect. OpenTelemetry tool spans can also capture the original output before the hook runs, even if the hook then rewrites what Claude reads. Preventing or modifying a call ahead of execution is the job of a `PreToolUse` hook.